**Claude Agent SDK (Python): installing with uv**

uv is a fast Python package manager that handles virtual environments automatically, and it is one way to install the Python Claude Agent SDK. Once uv itself is installed, initialize a project and then add the SDK:

```bash
uv init
uv add claude-agent-sdk
```

`uv init` initializes the project, and `uv add claude-agent-sdk` brings in the SDK package.